**The `allowWithoutSandbox` managed setting**

`allowWithoutSandbox` sits under `remoteTools` in Claude Code's managed settings. On Team and Enterprise plans, members who connect a machine to Claude Science with remote control (Claude Code 2.1.347 or later) can, by default, turn off the sandbox or allow Slurm jobs outside it. The sandbox limits which files and sites code can reach. An Owner blocks both actions by adding this in **Organization settings > Claude Code > Managed settings**:

```
"remoteTools": { "allowWithoutSandbox": false }
```

Settings saved on that page replace most Claude Code settings deployed to devices, so the Owner should copy those in as well.